**Q: My MCP server wraps a cloud API that already returns a job ID and runs things in a queue. How should that map onto MCP?**

Pair each external job with an MCP task. MCP Tasks, the Model Context Protocol extension for asynchronous execution, is a good fit for servers that wrap an API built around job IDs, such as cloud deployments, async APIs and queued work.

The pattern has two steps. At the moment your server creates the job in the external system, return a task to the client in the form of a `CreateTaskResult`. Then, when the external job completes, resolve the task. In between, the client polls `tasks/get` with the `taskId` rather than waiting on an open request.